**Q:** Claude has been walking me through one of the claude-quickstarts self-hosted sandbox poller demos and now says there's a step I have to do myself. Something about a key?

**A:** That's the environment key, which the host uses to poll the self-hosted Managed Agents environment for work. You mint it in the Console: open Environments, pick the environment that `ant apply` created, then Keys. The environment's `env_...` ID appears in the apply output and in `claude-lock.json`. Next, copy the example file:

```
cp .env.example .env
```

Add `ANTHROPIC_ENVIRONMENT_KEY=...` to `.env`, noting that the example line is commented out. Paste the key there yourself. The `CLAUDE.md` runbook tells Claude never to echo or log it.